A research software engineer is asked to look over an analysis that a scientist ran with Claude Science in Claude. Sitting at the scientist's desk, he wants to read all the code in order, then take it away to modify one step.

The **Notebook** view fits the first job. After Claude has run code with Claude Science, selecting **Notebook** (the book icon) at the top of the chat shows that code step by step, with its results and figures.

The view is for reading only, and code can't be edited or run there. For his modification, he downloads it as a Jupyter notebook and works on that copy.